**Keeping personal mappings from bypassing an approved list**

Nadia is the IT administrator for a media agency and restricts Claude Code to a short list of models. She worries that a contractor could write a personal mapping from a model ID to some other endpoint and then launch with that ID on the command line.

Claude Code v2.1.200 or later covers this. When the `availableModels` allowlist is set in managed settings, only `modelOverrides` entries from managed settings apply to an Anthropic model ID passed through `--model`, `ANTHROPIC_MODEL`, or an `ANTHROPIC_DEFAULT_*_MODEL` variable. `modelOverrides` is the setting that maps Anthropic model IDs to provider IDs. Claude Code ignores overrides in user or project settings for those IDs, and it never resolves an ID that the managed list excludes through `modelOverrides` from any settings source.

Nadia puts both keys in managed settings and makes sure every machine runs v2.1.200 or later.